**Q: An MCP skill tells the model to "choose the right template from `templates/`". How can it see what's in there?**

If the originating server declares `directoryRead`, the host SHOULD surface directory navigation to the model, according to the host guidelines of SEP-2640 (MCP Skills Extension, created 2026-04-23). A host with a `read_resource` tool can route calls that target a directory resource (`mimeType` `inode/directory`) to `resources/directory/read` and return the child listing. A host that mounts `skill://` namespaces at virtual paths turns an `ls` of a mounted path into that same call:

```json
{
  "jsonrpc": "2.0",
  "id": 7,
  "method": "resources/directory/read",
  "params": {
    "uri": "skill://pdf-processing/templates"
  }
}
```

The listing covers direct children only. For a skill whose entry has a `resources` manifest, the result does not extend what the host may read.